**How many separate rates go into the cost of a Claude API task that uses prompt caching?**

Five, one for each token count in a response's `usage`:

- uncached input, at the input price
- 5-minute cache writes, at 1.25x the input price
- 1-hour cache writes, at 2x the input price
- cache reads, at the model's cache-read price, which differs by model
- output, at the output price

Price each count at its own rate, then add the results over all the requests that make up the task. An agent task with 30 requests is the sum of 30 such calculations. For the aggregate view, the Usage and Cost Analytics API reports it.